A connection to cerebrium.ai and a skill for working with Cerebrium arrive together in one Claude marketplace plugin. The connection comes from a component called Cerebrium Docs, while the skill goes by the name `cerebrium`. Those two items are everything the listing shows as included, and the plugin that contains them is Cerebrium Skills.